**Building an agent from Claude Code and asking for workflows**

A developer working in Claude Code might ask for dynamic workflows on a Claude Managed Agents (beta) agent whose code is being written. The request concerns the agent under construction, so the change goes into that agent's configuration: its `multiagent` field gets `{"type": "multiagent_20261001", "workflows": {"type": "enabled"}}`. Claude Code also has something called dynamic workflows, run through its `Workflow` tool, but that is a different feature from the Managed Agents setting.